The CoCounsel Legal connector, which Thomson Reuters offers to bring CoCounsel Legal into Claude, provides five tools. Its Claude marketplace listing gives their names in this order:

```
start_cocounsel_chat
ask_cocounsel
upload_file
list_cocounsel_files
get_cocounsel_output
```

Four of these five identifiers contain the word `cocounsel`. The exception is `upload_file`, the third tool in the list.